**Selecting newsletters by sender and cutoff date**

Finding old newsletters takes two conditions: who sent them and when. The email-agent demo's archive-old-newsletters action handler (TypeScript, `claude-agent-sdk-demos` repository) joins three senders with `OR` inside parentheses, then appends a date limit:

```typescript
const query = `(from:newsletter@techcrunch.com OR from:crew@morningbrew.com OR from:noreply@hackernewsletter.com) before:${dateStr}`;
```

Here `dateStr` is the cutoff date written with slashes, produced by `cutoffDate.toISOString().split('T')[0].replace(/-/g, '/')`. The finished Gmail query string goes to a method on the handler's `context` object, called as `context.emailAPI.searchWithGmailQuery(query)`.